Dependencies and evaluation status complete an entry in an enterprise's internal Agent Skills registry, next to purpose, owner and version. The dependencies field lists what the Skill requires: MCP servers, packages or external services. The evaluation status field holds the date of the Skill's last evaluation and the results of that evaluation. The organization maintains both fields for each Skill in the registry.